The function `adapter.load(path) -> dict` marks the boundary between the two parts of the Claude API skill's hillclimb eval reporting. On one side, an adapter reads a run directory in whatever shape it has. On the other, a renderer produces `report.html`. The dict that crosses the boundary must match the hillclimb state schema (v2), whose required top-level fields are `metrics`, `variants` and `examples`. No other agreement binds the two parts, and the renderer holds no opinion about the origin of the data.